A startup's head of product has read eight sections about her AI feature and asks the plain question: can we launch, and if not yet, who has to do what?

Section 9, Recommendation, of the default AI impact assessment template in the aia-generation skill (ai-governance-legal plugin, repository anthropics/claude-for-legal) gives one of four outcomes: APPROVED, APPROVED WITH CONDITIONS, CHANGES REQUIRED or NOT APPROVED.

Any conditions appear as a checklist of specific actions to finish before deployment, each with an owner and a deadline. The section then states whether privacy review is required. If it is, the instruction is to run `/privacy-legal:pia-generation`, provided that plugin is installed. A privacy impact assessment asks whether personal data is handled lawfully, and the AI assessment does not substitute for it. The section ends with a sign-off giving a name and date.